Why would a request fail when the last ten turns were sent back untouched? A developer of a home-renovation planner asked this after writing a function that condenses the first weeks of a project chat into a paragraph. The recent turns with Claude Sonnet 5.6 were copied exactly, thinking blocks included, yet the Claude API answered with a 400 error.

Exact copies of recent turns aren't enough. Claude Sonnet 5.6 is a model with preserved thinking, and the API runs a prefix check: changing the system prompt, tools, or an earlier message can make the thinking after it invalid. Once the planner's own code summarizes or cuts older turns, the messages that a kept turn's thinking followed are gone, so that thinking fails the check.

The planner can remove the thinking from kept turns or send `"drop_block"`. Claude still reads those turns without it.